Faces in the preview window of Liam's warehouse-support app have red and blue swapped. His color math is correct, but he wrote each pixel's bytes as red, green, blue.

According to the UI Integration Guide for Zoom Video SDK Windows, which belongs to the Zoom plugin in anthropics/knowledge-work-plugins, the bytes go in BGR order because that is the bitmap format. The WinForms wrapper creates its bitmap as `PixelFormat::Format24bppRgb` and writes converted frames through `rgbPtr`, the pointer to the locked bitmap's memory:

```cpp
// Write BGR (bitmap format)
rgbPtr[y * stride + x * 3 + 0] = (byte)B;
rgbPtr[y * stride + x * 3 + 1] = (byte)G;
rgbPtr[y * stride + x * 3 + 2] = (byte)R;
```

Each pixel takes three bytes starting at `y * stride + x * 3`. Blue sits at offset +0, green at +1 and red at +2, so Liam swaps his first and third assignments.